A sales associate at a brokerage is preparing notes for a client who is weighing one bond against another. Before running an analysis, he wants to know what the finished report will contain.

The report from `/analyze-bond-rv`, a command in the LSEG Financial Analytics Plugin, has four standard parts. There is a bond summary table. There is a spread decomposition showing the G-spread (the spread over the risk-free curve), the credit spread and the residual left after subtracting the second from the first. There is a scenario P&L table from the rate shock runs. Finally, there is a rich/cheap assessment of whether the bond looks expensive or inexpensive. A side-by-side comparison is added only if a benchmark bond was provided, so he should supply the client's second bond as the benchmark to get it.